When advancement in a project is handled informally, the outcomes become inconsistent and hard for the community to see into. The Model Context Protocol (MCP) project answered that problem with a formal ladder of roles. Everyone involved gets clear expectations and shared terms for talking about advancement, and advancement decisions carry accountability. Contributors can also put themselves forward through self-nomination, so gatekeeping is reduced. This reasoning comes from SEP-2148, the MCP Contributor Ladder, a Process SEP created 2026-01-15 that has reached Final status.